Ravi's internal help agent works, but it doesn't yet fit his company. He wants the infrastructure wiki space checked before the archived one, shorter and drier replies, an earlier admission of doubt, and the legacy ticketing database left alone.

All four preferences belong in the `/ask-the-company` skill he builds in Claude Cowork, which is the named, shareable form of his agent for answering engineers' questions. He adds them by talking with Claude. Through conversation he can layer in which spaces and repos to search first, the "I'm not sure" threshold, the tone, and the systems that are off-limits. A few minutes of this is enough for the skill to reflect his stack from then on. Ravi should review the skill afterward and save it if Claude hasn't already.